`BetaBase64PDFBlockParam`, `anthropic.Transport`, `anthropic.ProxiesTypes`, `anthropic._types.AsyncTransport` and `agent_toolset.READ_MAX_BYTES` are deprecated names that v1 of the Anthropic Python SDK removed. In that order, their replacements are `BetaRequestDocumentBlockParam`, `httpx2.BaseTransport`, `httpx2.Proxy`, `httpx2.AsyncBaseTransport` and `DEFAULT_MAX_FILE_BYTES`. The `httpx2` package is the HTTP library that v1 is built on. Update the imports when migrating from `0.x`.

```python
from anthropic.types.beta import BetaRequestDocumentBlockParam
from anthropic.lib.tools.agent_toolset import DEFAULT_MAX_FILE_BYTES
from httpx2 import AsyncBaseTransport, BaseTransport, Proxy
```